**Q: A colleague asked for our "scrub predicate" on the Claude app eval. I nodded, but what is that?**

A: It is a rule that picks out anomalous zeros in eval results. A typical one flags an attempt that completed with score 0 while its wall-clock time and request count were far below the task's normal floor. Two conditions come with it. The rule must be pre-registered, meaning you decide it before any scores exist rather than after seeing which zeros hurt. You also report results both ways: raw, and scrubbed with the predicate applied. If you are hill-climbing a Claude-powered app (changing it and re-running a fixed eval), write the predicate down before the runs produce numbers.